A tech lead migrating a large monorepo used to split the work into batches of 20, since that was how many helpers Claude Code ran in parallel. His intern, on a laptop with 4 GB of memory, asks whether she gets the same number.

Those helpers are subagents, and their cap moved. Claude Code 2.1.349 (December 16, 2026) changed the default limit on subagents running at once in a session from 20 to 64. With 4 GB of memory or less, the default became 32, which is the figure for the intern's laptop.

Either of them can choose another limit with the environment variable `CLAUDE_CODE_MAX_CONCURRENT_SUBAGENTS`. To return to the earlier number, for example:

```bash
export CLAUDE_CODE_MAX_CONCURRENT_SUBAGENTS=20
claude
```